**Letting the model retry a denied tool call**

After a tool call has been denied in Claude Code's auto mode, a hook can signal to the model that trying the call again is permitted. The signal has no effect on no-verdict denials, where Claude Code disregards it. To send it, the hook prints `{"hookSpecificOutput": {"hookEventName": "PermissionDenied", "retry": true}}`. The field is `retry`, and the event that supports it is `PermissionDenied`.